**`anthropic-version` values by Bedrock module for Claude 4.6 and earlier (Rust)**

`anthropic-version` is a header that must be added to a Claude API Rust SDK call when the model is Claude 4.6 or earlier on Amazon Bedrock. Its value is `"bedrock-2023-05-31"`, except with the `bedrock_mantle` module, where it is `"2023-06-01"`. The header goes on the call through `.header(...)`:

```rust
.header("anthropic-version", "bedrock-2023-05-31")
.header("anthropic-version", "2023-06-01") // use this one instead with bedrock_mantle
```

Only one of the two lines applies to a given call. Pinning an older Rust release isn't an alternative, since none exists for this purpose.